**Q: We have an existing dev container, and half the team is on JetBrains while the other half uses VS Code. How do we get Claude Code installed for everyone?**

Use the Claude Code Dev Container Feature, which installs Claude Code into any dev container. You add it to the `features` block of `devcontainer.json` and then rebuild:

```json
"features": {
  "ghcr.io/anthropics/devcontainer-features/claude-code:1.0": {}
}
```

These settings work with any tool that supports the Dev Containers spec, such as VS Code, GitHub Codespaces or JetBrains IDEs, so one configuration covers your mixed team. There is one difference between editors. Opening the container in VS Code or Codespaces also adds the Claude Code VS Code extension, while other editors, JetBrains included, ignore that part.